A `text` block is what lets tab context render on a browser use tool (`browser_toolset_20260801`) result in the Claude API. Without one, as on an image-only `screenshot` result, the `browser_state` tab report is neither rendered nor remembered, and the `Tab Context` footer waits for the next result holding both text and that block. Adding a brief line such as `Screenshot captured.` beside the image delivers the change immediately. Download events are the exception: the API writes their lines as a text block, and the footer comes after them.